A project-tracking agent connects to an MCP server maintained by another team, which adds tools from time to time. The developer worries that a newly added tool could start running before anyone has looked at it.

Claude Managed Agents (beta) addresses this with two levels of permission policy on the MCP toolset. Put `always_ask` in the toolset's `default_config`, so that a tool the server adds later, or any tool lacking its own policy, waits for approval. Then set a policy for each known tool in the toolset's `configs`.

For tools that only read data, such as listing tickets, use `auto`, under which the server evaluates each call. Tools that change data also get `auto`, unless their changes outside the sandbox cannot be undone. A tool that permanently deletes a project should be `always_ask`. In Java and PHP the default field is `defaultConfig`; C# and Go use `DefaultConfig` and `Configs`.